**Q: Would the support-desk eval in single-agent-loop-kit have caught an agent making an extra backend write?**

At the time of the as-tool run on 2026-10-09, that depended on the task. Tasks t01 to t12 in the `anthropics/single-agent-loop-kit` example did not set `only_expected_writes`, so an extra write on those tasks was seen only through `compare.py`, which lists the tasks whose writes changed. Two settings checked unwanted writes directly. Tasks t13 to t17 set `only_expected_writes`, and tasks t03, t05 and t06 set `forbidden_actions`. The run's plan listed the reliance on `compare.py` for t01 to t12 among the gaps it noticed in the eval.